**When a stored project ID is no longer where the work happens**

A system that tags claude.ai projects for Claude Enterprise cost reporting may keep a table of classic project IDs. One of those IDs can stop pointing to the place where fresh work runs. The cause is an upgrade to the new projects experience: afterward, work moves to the upgraded project, which carries a separate ID. Account for upgrades when designing against the beta Admin API project tag endpoints.